**Where to find sample code for a Zoom SDK desktop app**

Developers building a Zoom SDK desktop app can start from a sample repository for their platform and toolkit. A GTK app on Linux corresponds to https://github.com/tanchunsiong/videosdk-linux-gtk-quickstart, a Qt app on Linux to https://github.com/tanchunsiong/videosdk-linux-qt-quickstart, and a C# app on Windows to https://github.com/tanchunsiong/videosdk-windows-dotnet-desktop-framework-quickstart. All three sit under the GitHub account tanchunsiong. They are the sample repositories listed in "SDK Wrappers and GUI Integration", a guide from the partner-built Zoom plugin in Anthropic's knowledge-work-plugins repository.